**Anthropic's designated point of contact for authorities and regulators**

The designated point of contact for authorities and regulators is a dedicated email address through which government authorities and regulators can reach Anthropic directly. Anthropic lists the address in the Claude Help Center article titled "Point of Contact for Authorities and Regulators." The address is reserved for government authorities and regulators, and Anthropic directs other types of inquiries to separate mechanisms.